Each quarterly release of an open-source charting library follows a text-file checklist: bump versions, regenerate examples, run tests, draft notes. The maintainer pastes the steps into Claude Code one at a time and stays at the keyboard for the whole afternoon.

Two Claude Code changes from May 28, 2026 apply here. Workflows became available as a research preview, letting users define and run multistep agentic plans, meaning sequences of steps that the agent carries out. The release checklist is a natural candidate to define as a Workflow. On the same day, Auto mode was expanded to more users for long-running tasks, which is the kind of work a full release run represents. The expansion was to more users, not stated as all, so the maintainer should confirm access. Details on both are in the Claude Code documentation at https://code.claude.com/docs.